A request for a Zoom recording file can come back as a redirect, a response that sends the client on to another address. Failing to handle such responses is a common pitfall when an app downloads recordings from a recording's `download_url`. The warning appears in the Zoom plugin for Claude, kept under `partner-built/zoom-plugin` in the anthropics/knowledge-work-plugins repository, in the rest-api skill's example titled "Recording Pipeline (Webhook -> Download -> Store)".